**SpotDraft in the Claude Marketplace**

SpotDraft is a plugin offered through the Claude marketplace. It links Claude to a user's SpotDraft workspace, and the listing sums up its purpose in one line: "Search, review, and manage contracts from your SpotDraft workspace, right inside Claude."

The listing names its audience directly. The plugin is built for legal, sales and ops teams who work in SpotDraft every day and who want context about a contract without stepping out of their workflow.

Much of what the connection offers is retrieval. Once SpotDraft is connected, Claude can bring up the details of a contract, its metadata and its version history. Claude can also search and filter across the whole contract repository, so a question does not have to be limited to a single agreement. Two further kinds of record can be looked up as well: counterparties, meaning the other parties to a contract, and templates.

The plugin is not confined to reading. According to the listing, Claude can kick off approvals for a contract or send a contract out for signature. A salesperson who uses SpotDraft daily could therefore ask Claude to find an agreement, check its version history, and then start approvals, all from inside Claude.